`issuer_url`, `jwks.discovery_base` and `jwks.url` are the URL fields that Anthropic validates in Claude Platform's Workload Identity Federation, whenever the URL is one that Anthropic connects to. The scheme must be `https` and the port `443`, whether explicit or default. The host must be a public DNS hostname that resolves to public IP addresses, and IP literals are not accepted. A failure returns `400 invalid_request_error`, with the field name prefixed to the message:

```text
issuer_url: url must use https scheme
```